**Line breaks in PyCharm, Android Studio, and gnome-terminal**

A developer running Claude Code in a JetBrains IDE, such as Android Studio or PyCharm, adds a line break to a prompt with Ctrl+J, or with a backslash (`\`) followed by Enter. The same applies to gnome-terminal and to Windows Terminal releases older than 1.25. These two methods are needed there because the shortcut that most other terminals accept for a newline, Shift+Enter, is not available in this group.